A hobbyist sketching a Claude Code plugin gets stuck on one question: where can his code find out how many tokens the session has used? The Token Weather mod in anthropics/claude-code-playground started with the same gap. The original idea, which Claude wrote, said: "I haven't confirmed which event or call gives the token counts, so that needs a check."

The build settled it by finding `$.session.usage()`. That call returns the same figures as the Claude Code status line, so Token Weather displays real numbers rather than an estimate. The mod calls it after each main-loop turn and reads `context` from the result, which holds `tokens`, `window` and `percent`. Those values feed the forecast that it draws in the band above the prompt.